**Q: Our practice profile lists us as defense. I take it /claim-chart will lean toward gaps and defenses by default, but check with me first?**

That's right. In civil mode, the `/claim-chart` skill in Anthropic's claude-for-legal repository reads `## Side` in the practice profile to set its default posture. A value of `defense` defaults to mapping gaps and affirmative defenses, which means disproving or avoiding the elements. A value of `plaintiff` defaults to mapping the prima facie case, which means proving the elements. Either setting is only a default, and the skill tells Claude to confirm that the posture matches the matter at hand before starting.